**Choosing what to install, and what updates follow**

Someone who wants Claude Code to receive auto-updates from the `stable` release channel from day one can settle that during installation. Whichever channel is picked while installing, `stable` or `latest`, turns into the installation's default for automatic updates. A person who needs one exact release can supply its version number instead of a channel name. Both choices are made through the argument accepted by the Claude Code native installer, and leaving that argument off results in the latest version.